# The Alteryx Plugin for Claude: An Overview

Among the listings in the Claude plugin marketplace on claude.com is a plugin named Alteryx. Its listing describes three purposes. The plugin finds Alteryx assets, it answers business questions with Alteryx Auto Insights, and it builds and runs workflows for what the listing calls "governed, repeatable business analysis."

The plugin is made of two kinds of parts. Connections are listed by where they connect or run, and skills are named capabilities that each cover one type of task.

## Connections

Two connections come with the plugin, and they differ in location. The one called "Alteryx" connects to the address us1.alteryxcloud.com. The one called "Alteryx Local" runs on the user's own computer.

## Skills

Three skills are included, and their names line up with the three purposes in the listing's description:

- `alteryx-asset-discovery` corresponds to finding Alteryx assets.
- `alteryx-insights` corresponds to answering business questions with Alteryx Auto Insights.
- `alteryx-designer` corresponds to building and running workflows.

In total, the marketplace page shows five included items under the heading "What's included": two connections (Alteryx and Alteryx Local) and three skills (`alteryx-asset-discovery`, `alteryx-designer` and `alteryx-insights`). The same page offers an "Add to Claude" link.